**A colleague told me the Airwallex plugin for Claude has separate tools for an invoice's line items, and another one for finalizing the invoice. Is she right?**

She is. The Airwallex plugin's listing in the Claude marketplace names five tools for working with billing invoices. One creates an invoice, `create_billing_invoice`. Three deal with line items, the individual entries on an invoice: `add_billing_invoice_line_items`, `delete_billing_invoice_line_items` and `list_billing_invoice_line_items`. The fifth is `finalize_billing_invoice`. Creating an invoice, changing or viewing its line items, and finalizing it therefore appear as distinct tools in the Airwallex listing.